**`allowed_inference_geos`: consulted at save, at start and per turn**

`allowed_inference_geos` is the workspace setting that names which inference geographies are permitted. Claude Managed Agents compares an agent's `inference_geo` pin (the `"us"` or `"global"` value in its `model` object) with this list when the agent is saved, again when a session is created from the agent, and once more on every turn the session serves. The third comparison has a practical consequence: if the list is narrowed until it excludes the pin, sessions that are already running refuse any further turn.